An intern at a board-game publisher once built a pass-through service that rewrites each model request from the rules-explainer agents and stamps caching markers on it. The service has run untouched since release 0.15.0, and the agent server is due for an upgrade.

That rewrite should be switched off. When self-hosted Claude Managed Agents is upgraded from 0.16.0 or earlier, model calls from the new release can fail if a proxy adds `cache_control` to them. The fix is made in the proxy: turn off the behavior that injects `cache_control`.

The check belongs to the traffic that runs from the server to the inference provider, and it is handled while the old release is still running. If the same service also filters requests to the Claude API, it needs to allow the `anthropic-beta` header and the `thinking.block_binding` field too, or earlier thinking has to be turned off.